**Budgets and bids: which Google Ads Optimizer skill, and what does it cover?**

Use google-ads-budget-bidding. It is one of the 10 instruction-only skills in the Google Ads Optimizer plugin, which Automations.app makes and which is listed in the Claude marketplace. The skill reviews Google Ads budget pacing, impression share and bid strategies. It also reviews target CPA (cost per acquisition) or target ROAS (return on ad spend), along with reallocation options. As with the rest of the plugin, the inputs are exports or authorized read-only reports.